**Claude SDK rejects my large `max_tokens` value**

*I raised `max_tokens` to give thinking more room, and now the Claude SDK refuses the request. I'm not streaming, and I only want the finished message. What now?*

The SDK can refuse a non-streaming request that might run longer than 10 minutes, and a large `max_tokens` value can trigger that. Each SDK has its own threshold, so check the one for your language.

Switch the call to streaming. You can still work with a complete message: use the SDK's helper to collect the final message from the stream, then read it once it is assembled.